`initial_events`, when left out of a create request for a Claude Managed Agents (beta) session, results in a session that is only registered. The sandbox, the container where the agent's tools execute, is not provisioned during that request. It is brought up later, at the point the session first needs it, and creation by itself starts no work.